`max_tokens` caps the output of a Claude API request, and raising it is the fix when structured JSON output is cut off. Retry with room for about twice the output you expect, thinking included. Thinking tokens count toward the cap, and many models have thinking on by default. Output that the response doesn't return can also count. The Java and PHP SDKs spell the parameter `maxTokens`, while the C# and Go SDKs use `MaxTokens`.